**Decision guide: which admin permission fits the job on Claude Enterprise?**

Custom roles on Claude Enterprise plans can hand one administrative area to a member without making that person an Owner. The member's role must be set to "Custom" for any choice below to apply.

**The person tracks or controls spending.** Choose Billing. View shows plan details, seat counts, invoices, billing addresses, and usage spend. Manage is needed to change seats, update payment methods, edit billing addresses, or configure spend limits and extra usage. Either level opens two pages in organization settings: Billing, and Usage, which holds spend limits, credits, and extra usage.

**The person reports on adoption.** Choose Analytics, which exists only at View. It covers usage analytics, Claude Code analytics, feature adoption metrics, and surveys, which the member can create and view. The page opens from Analytics in the user menu, not from organization settings.

**The person curates shared tools.** Choose Libraries. At View, the member sees organization plugins and skills, marketplaces, publish requests, and connectors. At Manage, the member adds, edits, and removes organization-shared skills, plugins, and connectors, and directory management is included.

**The person handles directory listings.** Choose Directory management, available only at Manage. It allows submitting and managing directory listings and viewing observability for listings the organization has published.

**The person maintains design systems.** Choose Claude Design Admin, also Manage only. It allows publishing design systems, setting the organization's default design system, and deleting design systems.